**Browser sign-in switch on, with in-app Workforce Identity or in-app Entra ID**

On a `broker` connection that uses in-app Workforce Identity or in-app Entra ID sign-in, turning on **Allow Claude Code to sign in with the browser instead of the Entra broker** makes Claude Code 2.1.345 or later refuse each prompt until the developer signs in with `/login`. The developer's own Google Cloud or Azure credentials stop signing model requests. One exception applies: a computer whose managed settings set a cloud credential keeps that credential.